Refusal of the bucket in `transcripts_storage` gives a 400 error on the Admin API's External Storage attach request (Enterprise Frontier Safeguards, beta). Because a failed check changes nothing, any `safeguards_storage` in that request stays unattached too. Contact your Anthropic account team in two cases: `check` is `already_registered`, or the error says storage can't be attached for transcripts yet. The `transcripts_support` check has separate handling. For every other check, correct what its `message` describes and send the request again.